Marta runs a small marketing agency whose clients keep their customer records in different systems, and she would like to check and change those records from the same Claude conversation where she does the rest of her work. The Claude marketplace lists a plugin for this, Windsor.ai for CRM. A CRM is a customer relationship management system, the software that holds contacts, deals and the sales pipeline.

The plugin lets users report on their CRM and update it from Claude, with Windsor.ai as the link between the two. It covers six CRMs: HubSpot, Salesforce, Pipedrive, GoHighLevel, Zoho CRM and ActiveCampaign. Marta can compare that list with what her clients use, and for any match she can install the plugin with the "Add to Claude" button on its marketplace listing.